In the product-management plugin of Anthropic's knowledge-work-plugins repository on GitHub, `~~category` is a placeholder pattern. The plugin's files write two tildes followed by a category name wherever a tool is meant, and the placeholder stands for whatever tool the user connects in that category. For example, `~~project tracker` might mean Linear, Asana, Jira, or any other tracker that has an MCP server.